**`chats_count` and `attachments_count`**

`chats_count` and `attachments_count` are number fields in the Claude Compliance API's project details response, returned by `GET /v1/compliance/apps/projects/{project_id}`. `chats_count` gives the number of conversations in the project: its chats or, when the boolean `is_coordinated` is true, its remote sessions, counted up to 5,000. `attachments_count` gives the number of attachments contained in the project. An excerpt of a response:

```json
{
  "attachments_count": 3,
  "chats_count": 14
}
```